# Worked example: a listed bot's pull request that PR Steward ignored

Mina maintains a public repository on github.com. Another service's bot opened a pull request, a check failed, and PR Steward, the Claude Code feature that works on GitHub pull requests, never started. The bot is named in the `steward:` block of `.claude/skills/steward/SKILL.md`, and an Owner has confirmed that PR Steward's settings allow it.

**Step 1: look for a comment.** A comment from PR Steward would tell her which explanation to match. There is none here, which settles little, because some causes leave nothing behind.

**Step 2: look at the other bot pull requests.** When PR Steward can't read the `steward:` block, the block needs fixing, and the comment about it may sit on a different bot-opened pull request. Mina finds no such comment.

**Step 3: check auto-merge.** Having auto-merge on is one of the causes to consider on a bot's pull request. It is off.

**Step 4: check when the failure happened.** PR Steward doesn't start by itself unless a check failed in the 24 hours after the pull request was last opened, reopened, marked ready for review, or pushed to. This check failed minutes after the bot's push.

**Step 5: check the failed run's origin.** The workflow runs on `workflow_run`. In a public repository, PR Steward holds back when someone without write access may have started the failed run, or when it couldn't read where the run came from. The `workflow_run` and `pull_request_target` events are examples, as is a run that `github-actions[bot]` started.

**Fix:** Mina comments `@claude steward`, the same remedy that step 4 would have needed.